**Q: What can I customize when calling `createBarChart` from the build-dashboard skill, and what are the defaults if I pass nothing?**

In the build-dashboard skill of Anthropic's data plugin (knowledge-work-plugins repository), `createBarChart` draws a single Chart.js dataset with the legend hidden, `borderWidth: 1` and `borderRadius: 4`. Besides `options.horizontal` for orientation, it accepts three options. `options.label` names the dataset and defaults to `'Value'`. `options.colors` sets both fill and border; without it, the fill uses each entry of the `COLORS` list plus `'CC'` and the border uses `COLORS`. `options.format` is passed to the `formatValue` helper and defaults to `'number'`.

```javascript
datasets: [{
    label: options.label || 'Value',
    data: data,
    backgroundColor: options.colors || COLORS.map(c => c + 'CC'),
    borderColor: options.colors || COLORS,
    borderWidth: 1,
    borderRadius: 4,
}]
```